**Q: I'm new to the Claude for Manufacturing plugin. I saw a bid labelled "ready for buyer review" and assumed somebody ticks that off like a checklist box. Is that how it works?**

It isn't. The `supplier-quote-request` skill derives that status and never treats it as a checklist item of its own. Four prerequisites are judged separately for each bid, each with its evidence:

1. **Cost comparable**: priced per unit at the quantity break, currency stated, tooling and MOQ (minimum order quantity) known or flagged.
2. **Supplier approved** for this process, or its requalification named.
3. **Delivery evidenced**: a lead time that meets the first article date.
4. **Technical and quality terms accepted**: every mandated clause and the spec accepted as written.

The label follows from those four findings.